Claude chat, Claude Code, and Cowork are the three places where Anthropic says a user's connector access stays consistent when the organization manages it centrally. The connectors in question are MCP (Model Context Protocol) connectors, provisioned by an admin through the identity provider. This consistency is a property of enterprise-managed authorization, which Anthropic announced on June 18, 2026.